**What exactly does the sample Python `validate_command` for Claude's bash tool accept and refuse, and what slips past it?**

It tokenizes with `shlex.split`, refuses unparseable or empty commands, demands an allowlisted first token, and refuses later tokens that are shell operators or begin with `$` or a backtick:

```python
import shlex

ALLOWED_COMMANDS = {"ls", "cat", "echo", "pwd", "grep", "find", "wc", "head", "tail"}
SHELL_OPERATORS = {"&&", "||", "|", ";", "&", ">", "<", ">>"}

def validate_command(command):
    try:
        tokens = shlex.split(command)
    except ValueError:
        return False, "Could not parse command"
    if not tokens:
        return False, "Empty command"
    executable = tokens[0]
    if executable not in ALLOWED_COMMANDS:
        return False, f"Command '{executable}' is not in the allowlist"
    for token in tokens[1:]:
        if token in SHELL_OPERATORS or token.startswith(("$", "`")):
            return False, f"Shell operator '{token}' is not allowed"
    return True, None
```

An operator glued to a word gets through. In `cat data.txt|grep x`, the tokenizer leaves `data.txt|grep` as one token. The function is therefore no enforcement boundary; isolate the session in a container or virtual machine.